# Glossary for Reading the Availability of Managed Agents Webhooks

The terms below appear whenever a developer checks where webhooks for Claude Managed Agents run and how their data is treated.

**Webhook.** A signed delivery to a registered HTTPS endpoint that reports a major state change. It carries the event `type` and `id`, and the receiver fetches the full object with a `GET` call.

**Managed Agents API.** The API through which webhooks are supported. Developers can use it on two platforms, the Claude API and Claude Platform on AWS. On each one it is in beta and lists all models as supported.

**Beta header.** A value that lets a developer reach experimental features and new model capabilities on the Claude API before they join the standard API. `managed-agents-2026-04-01` is an example, and it is the one that Managed Agents webhooks need.

**Session.** A long-running interaction with an agent. Sessions hold state, and most real-time activity in them flows through the SSE event stream, while webhooks report the larger transitions.

**Transcript.** The stored record of a session. It persists until the developer deletes it.

**Zero data retention (ZDR).** One of two data handling categories listed for Managed Agents. The status is not eligible, with self-hosted Managed Agents under Legacy ZDR as the exception.

**HIPAA eligibility.** The second data handling category. Managed Agents does not have it, and no sub-feature is treated differently, so webhooks are not eligible for HIPAA.